An office manager at an architecture firm has blocked out her Friday afternoon. Her plan is to remove each employee's old Standard or Premium seat in Claude Enterprise, add the new kind, and email everyone a fresh invitation.

None of that is required. In the Claude Enterprise seat migration, Anthropic converts Standard and Premium seats in place to the single usage-based Claude Enterprise seat. Admins don't reissue seats, no invites need to be re-sent, and seats don't have to be manually removed and re-added. Her time is better spent verifying the result after the flip, for example by confirming the number of Claude Enterprise seats in Organization settings → Billing and spot-checking user assignments in Organization settings → Members. All employees should also log out and log back in once the migration is complete.